**Where Claude cache breakpoints can be placed**

Cache breakpoints, the `"cache_control": {"type": "ephemeral"}` markers that tell Claude's prompt caching how far to cache, are not restricted to text blocks in messages. They can also be added to system prompts and to tool definitions. Those two locations are the most common caching opportunities, because they rarely change between requests, and the cache is used only when content up to and including the breakpoint stays identical.